**How `allowed_hosts` entries match**

An entry in `allowed_hosts`, the host list of a Claude Managed Agents cloud environment with `limited` networking, matches one exact host. The exception is an entry that starts with `*.`. A plain domain therefore does not cover its subdomains, and `docs.example.com` is not within this list:

```json
["example.com"]
```

Listing the subdomain by name brings it within the list:

```json
["example.com", "docs.example.com"]
```